# Briefing: the `setup-zoom-websockets` skill in the Zoom plugin for Claude

Anthropic's knowledge-work-plugins GitHub repository includes a partner-built Zoom plugin, a Claude plugin for planning, building and debugging Zoom integrations. One of its reference skills is `setup-zoom-websockets`, invoked as `/setup-zoom-websockets`, which supplies background material on persistent Zoom event streams.

**When it applies.** The skill is intended for use after a request has been routed to a low-latency event workflow, in cases where persistent connections, faster event delivery or security constraints make WebSockets preferable to webhooks. Its opening instruction is to prefer workflow routing first and to turn to the file when WebSockets are plausibly better than webhooks.

**Trigger phrases.** Five are declared:

- "zoom websockets"
- "websocket event subscription"
- "persistent zoom events"
- "low latency zoom events"
- "zoom websocket connection"

**What it recommends.** A WebSocket is a persistent connection that your application opens to Zoom, while a webhook is an HTTP POST that Zoom sends to your endpoint. The skill favors WebSockets in four situations: real-time, low-latency updates are critical; security is paramount, with banking, healthcare and finance given as examples; the developer doesn't want to expose a public endpoint; or communication must run in both directions.

**What a developer needs first.** Three prerequisites are listed. The developer must have a Server-to-Server OAuth app in the Zoom Marketplace, must hold that app's Account ID, Client ID and Client Secret, and must have a WebSocket subscription with events enabled. For complete authentication flows the skill refers readers to the zoom-oauth skill, and it suggests running through its 5-Minute Runbook (`RUNBOOK.md`) before any deep debugging.